Two products at one startup run on Claude Platform: a trivia quiz generator whose bucket is in Amazon S3, and a gardening advice bot whose bucket is in Google Cloud Storage. The developer who looks after both assumes that the same party clears out expired encrypted data in each.

Under Enterprise Frontier Safeguards (EFS), in beta, the answer depends on the bucket type. The data is Sealed Safety Data (prompts, responses, and model reasoning, encrypted in Anthropic's format), with a retention period of up to 28 days after the request is sent.

For the gardening bot, the Google Cloud Storage bucket's own lifecycle rules delete each object after it's 28 days old and permanently remove it at least a day later. For the quiz generator, Anthropic deletes an Amazon S3 object once everything in it is past the retention period, with no cleanup to configure, though old versions and some objects stay longer.